**Handing a focused task to a separate helper**

Some jobs in Claude Code call for a dedicated worker that has different instructions, possibly another model, and its own set of tools. An output style, which adjusts how Claude responds throughout the session, doesn't provide that. What fits is a helper whose work happens in a context apart from the main conversation, guided by a system prompt of its own, with a summary returned at the end. Claude Code calls this a subagent.